While preparing a renewal call, an account manager named Grace opened three search results. She based her notes on one and closed the other two as irrelevant. The developer who maintains her team's search integration wants to know which label to report for each.

The enterprise-search skill in Anthropic's claude-tag-plugins repository sends such labels as the `event` field of the Glean `/rest/api/v1/feedback` endpoint, and it sorts them into two groups. `UPVOTE`, `CLICK` and `VIEW` mean the result was useful: it was read and relied on. `DOWNVOTE` and `DISMISS` mean the result was not useful: it was opened or considered and then rejected.

Grace's chosen document fits the first group, and the two she discarded fit the second. Each request pairs one event with the results' tracking tokens:

```json
{"event": "DISMISS", "trackingTokens": ["token-from-search-result"]}
```

Opening a result does not make it useful under this scheme, since an opened result that was rejected belongs with `DOWNVOTE` or `DISMISS`.